It is late, and Hana, who builds a scheduling tool for a veterinary clinic, has watched a third attempted fix fail on the same calendar bug. She wonders whether to try a fourth patch or to step back and question how the code is put together.

The debugging methodology in Superpowers, a plugin for Claude Code, has a safeguard for this moment. After three failed fix attempts, it triggers an architectural review, which turns attention to the structure of the software. The safeguard sits inside a systematic process that runs through root cause investigation, pattern analysis, hypothesis testing and implementation. Had Hana been debugging with Superpowers, her third failure would have been the threshold, and the next step would be the review of the architecture.